Adding or removing files on Claude Models on Google Cloud (Anthropic managed) is beyond `roles/claude.viewer`; of the predefined IAM roles, it takes `roles/claude.user` or `roles/claude.admin`. A new file is created with `POST /v1/files` under `files.create`, and one is removed with `DELETE /v1/files/{file_id}` under `files.delete`. All three roles can see which files exist, because each holds the permission for `GET /v1/files`, which is `files.list`.